A landscaping franchise's developer is writing an "undo" button for the tool that manages Claude's extensions in Slack. It resends the previous list, and for one scheduling extension it fails with `plugin_not_available`.

In the Claude Tag API (beta, Claude Enterprise only), putting a removed plugin back into a Bundle, the configuration attached to Slack channels or workspaces, isn't guaranteed. The organization must have no restriction on changes, and the plugin must still satisfy all conditions for adding plugins. If an administrator has set it to `not_available`, or a group has its own setting, it no longer qualifies.

Clearing those settings can make the plugin available to more members, so follow this order:

1. Write down the `not_available` and group settings.
2. Clear them.
3. Add the plugin with Update Bundle Plugins in every Bundle that needs it.
4. Restore the recorded settings.